**Q: Does a Claude Tag channel rule only affect channels created after I add it? And which workspaces does it reach?**

It reaches existing channels too. A channel rule, which attaches a bundle by channel-name pattern, grants that bundle in every matching channel Claude is in under the rule's scope, including channels Claude was invited to before the rule existed.

The scope depends on where you set it. A rule for all workspaces, or one on the **Slack** page, covers matching channels in every connected workspace. A rule on one workspace covers only that workspace's matching channels. One exception applies: a channel whose name matches a blocked pattern stays off-limits even when a rule matches it, except in some Enterprise Grid setups.